`ai-readiness`, a slash command in the private-equity plugin of Anthropic's anthropics/financial-services repository, instructs Claude to load the skill of the same name and scan portfolio companies for AI leverage. The scan has three parts. The first is a go / no-go gate applied to each company. The second is a set of quick wins ranked across the portfolio by their impact on EBITDA (earnings before interest, taxes, depreciation and amortization). The third consists of replays that hit multiple companies at once. The command's instruction opens with these words:

```text
Load the `ai-readiness` skill and scan portfolio companies for AI leverage
```